Before approving an upgrade, the manager of a call-center coaching tool asks, "Will we lose anything?" The tool streams Claude's suggestions from Amazon Bedrock, and two modules mention the same unusual stream event. One throws it away so the display does not break. The other copies its contents into a weekly usage spreadsheet.

The event is the `amazon-bedrock-invocationMetrics` frame. The `anthropic` Python SDK 1.x skips Bedrock stream event types that it does not know instead of yielding them, and this frame is the only known case.

For the display module, the filter has nothing left to catch and can be deleted. The spreadsheet module consumed invocation metrics, so it loses that data on 1.x. That loss is a decision for the tool's owner and belongs in the upgrade report. The SDK asks users who consumed the metrics to open an issue.